**A first look at Claude spans with nothing instrumented yet**

For a project that has never produced a trace, spans from the Anthropic SDK need somewhere to appear, and the console is the starting point. Printing them there is the purpose of a console exporter, which such a project installs along with the OpenTelemetry SDK. The situation differs when the OpenTelemetry SDK is already in the application: then no OpenTelemetry install is called for, only the latest Anthropic SDK.